**Q: I deployed the MCP tunnel stack, but I'm an engineer and not an Owner in our Claude Enterprise org. What do I hand over, and what does the Owner click?**

Give the Owner the connector URL, the authentication settings to choose, and any OAuth client ID. In the standard flow, the Owner then:

1. Opens **Organization settings > Connectors** in claude.ai and clicks **Add** or **Add connector**.
2. Selects the custom connector option, and **Web** if asked for a type.
3. Enters the URL, checks or enters the name, and chooses the authentication settings.
4. Leaves **Tunnel OAuth configuration** off and clicks **Add**.

Different steps can apply if the OAuth authorization server is inside your network or its source-IP allowlist blocks Anthropic, so check that first.